**Is `page` a page number when listing agent versions on Bedrock?**

*Question:* I assumed `page=2` would give me the second batch of versions for my Claude Managed Agents agent on Bedrock. Is that how it works?

*Answer:* That is not how `page` works here. On the beta List Agent Versions endpoint for Amazon Bedrock, `GET /anthropic/v1/agents/{agent_id}/versions`, the optional `page` query parameter is a string that holds an opaque pagination cursor. A cursor is a marker that the API hands you, and "opaque" means that you pass it along as it is, without parsing it or building your own. The cursor for the following batch comes in the `next_page` field of the response, and that value is what belongs in `page`. A page counter such as 2 is not a cursor.